Each night Farid's data-pipeline agent reads dozens of large CSV files through the Claude API. His client code counts tokens after every turn and blanks out old file contents once a limit is passed. He would like the server to take over that bookkeeping.

Tool-result clearing, part of the API's context editing feature, does this. It replaces old tool outputs with short placeholders and keeps the record that each call happened. Its identifier is `clear_tool_uses_20250919`, and it requires the beta header `context-management-2025-06-27`. The dates in the two strings differ, so Farid should copy each one exactly.

Clearing is triggered server-side by a token threshold, 100K tokens by default. Neither his code nor the model has to decide when it runs. It suits his files because they can be re-read: the agent calls the tool again when it needs one back.